Publishing a new plugin or version, switching which version members are served, and deleting a plugin are all changes made through `POST` or `DELETE` requests in the Claude Enterprise Plugins API. The same holds for setting or removing installation settings and for setting a marketplace's default. One scope on an Enterprise Admin API key covers all of these operations, along with marketplace validation: `write:plugins`.